`speed: "fast"` is the request setting for fast mode, and it stopped being accepted for Claude Opus 4.8 on November 30, 2026. From that date, a request that names `claude-opus-4-8` and includes this setting returned an error. The model itself remained available. An application has two ways forward: it can remove `speed` from its requests to `claude-opus-4-8` and stay on Claude Opus 4.8, or it can migrate to Claude Opus 5.5 and go on sending `speed: "fast"`.